Scattered blog snippets were all a vinyl record shop's developer had collected while planning a shopping helper. She wanted code she could run, steps for setting it up, and something written down about safety.

All three are in one GitHub repository, `anthropics/commerce-agents` (https://github.com/anthropics/commerce-agents), the home of Claude for commerce. That is an open-source blueprint for a customer-facing shopping agent and a merchant agent on Claude. Besides the code, setup instructions, and safety documentation, the blueprint offers runnable examples in four verticals: retail, travel, telecom, and entertainment. The retail example is the closest match for a record shop.

When she is ready to leave the sample behind, the blueprint's Claude Code plugin scaffolds the same design against her own systems. What she gets is reference code to fork and adapt; it is neither a hosted service nor a supported product.